**Troubleshooting: early-2026 features missing or changed in the Anthropic Java SDK**

*Symptom: `output_config` is not available on message create params.*
The project probably uses an anthropic-sdk-java version before 2.12.0. Structured outputs reached the Java SDK in two stages. Version 2.11.0 (2025-11-14) supported the structured outputs beta. Version 2.12.0 (2026-01-29) added Structured Outputs in the Messages API and put `output_config` on message create params. Upgrade to 2.12.0 or later.

*Symptom: request logs show the message format under a different field after an upgrade.*
This is expected. With 2.12.0, the SDK migrated to sending the message format in `output_config` rather than `output_format`. Update any test or log check that looks for `output_format`.

*Symptom: there is no support for Claude Opus 4.5, Effort, Autocompaction or Computer Use v5.*
All four were added in 2.12.0, together with advanced tool use features. A build on 2.11.0 predates them.

*Symptom: a warning about thinking appears with Claude Opus 4.6.*
Release 2.13.0 (2026-02-05) added Claude Opus 4.6 and adaptive thinking, and it included a warning for thinking-enabled usage on the new model. The warning was a deliberate addition in that release.

*Symptom: speed mode is missing although Claude Opus 4.6 is supported.*
The two arrived two days apart. Speed mode support came in 2.14.0 (2026-02-07), so a project on 2.13.0 has the model and adaptive thinking but not speed mode.

For each symptom, check which SDK version the build actually resolves and compare it with the release named above.